Someone who creates a project while working in Cowork and later switches to Chat finds that project there too, because Claude Desktop on Claude for Government keeps one list of projects for the two modes. Chat handles simple conversations, and Cowork handles longer tasks with a local workspace folder. A colleague at the same agency does not see that project, since Claude for Government does not share projects from one user to another.